Free Claude users have three support resources: all help documentation, Fin (Anthropic's AI support bot), and account deletion support in cases where self-serve deletion is unavailable. To get support, log in to your Claude.ai account, click your initials or name in the lower left corner, select "Help," and then select "Get help." The support messenger lets you search help resources and chat with Fin.